**Regime test: a built-in stop signal**

The regime test is a by-product of entering a Claude cost-search staircase walk on the top model row. It asks whether the highest cost-plausible new-generation tier clears the pre-registered quality floor at any effort level. When every cell in that row fails, the eval sits at or above the models' capability frontier. An upgrade in that regime is a quality story and not a cost story. The correct response is to stop searching for savings and to say so plainly.